Ready servers paired with a failed Helm command point to a possible key mismatch when you restore a self-hosted Claude Managed Agents database on Kubernetes. The restored database contains the environment keys as they stood at backup time, while the dispatcher (which manages sandboxes) may hold a key newer than the backup. So if deploying the server chart with `helm upgrade cma-server kubernetes/server/chart --namespace cma-server -f cma-server-values.yaml --wait` fails although the servers are ready, check the dispatcher's environment key.